Novelists using a co-writing app on Claude Sonnet 5.5 can reword any earlier prompt, and many unfinished drafts already contain such revisions. The developer must decide what happens to those drafts after the move to Claude Sonnet 5.6.

Claude Sonnet 5.6 verifies that nothing before a returned thinking block has changed, including blocks from Claude Sonnet 5.5 and Claude Haiku 5.5. A running conversation on either model that has an edit, or needs one, has two paths. It can finish on its current model, or it can move over and drop the failing blocks. Dropping requires the `thinking-binding-controls-2026-08-01` beta header and this setting until the conversation ends:

```json
"thinking": {
  "type": "adaptive",
  "block_binding": { "prefix_mismatch_behavior": "drop_block" }
}
```

Dropped blocks are listed in the response's top-level `input_transformations` array. This route is a stopgap, since dropping blocks can raise output tokens.